# Architecture decision record: hosting a Claude Haiku 4.5 agent with long sessions

**Context.** A ticket-triage agent runs on Claude Haiku 4.5, and its sessions are expected to outgrow the context window. It needs compaction, the Claude Platform mechanism that substitutes a summary for older conversation history. The team has accounts on both AWS and Google Cloud.

**Constraint 1: the model fixes the product.** Claude Haiku 4.5 is in the compaction lists for Managed Agents only. No platform lists it for Messages API threshold compaction, where the sole Haiku entry is Claude Haiku 5.5. Keeping Haiku 4.5 therefore means Managed Agents.

**Constraint 2: the product narrows the platform.** Managed Agents compaction is in beta on the Claude API, Claude Platform on AWS and Claude Models on Google Cloud (Anthropic managed). Amazon Bedrock and Amazon Bedrock (bedrock-runtime) list only the Messages API, which removes them from consideration.

**Constraint 3: room to change models.** Claude Platform on AWS and Claude Models on Google Cloud (Anthropic managed) share a common set, in beta, across the Messages API and Managed Agents: Claude Fable 5.2, 5.1 and 5; Claude Opus 5.6, 5.5, 5, 4.8, 4.7 and 4.6; Claude Sonnet 5.6, 5.5, 5 and 4.6; and Claude Haiku 5.5. Each adds Claude Haiku 4.5 for Managed Agents.

**Decision.** Run the agent in Managed Agents on Claude Platform on AWS, with the Anthropic-managed Google Cloud offering as the alternative.

**Consequences.** Compaction is always on in Managed Agents, so no opt-in is written. Every compaction emits an `agent.thread_context_compacted` event, which the team will count to learn how often sessions are compacted.